**Q: When I have Claude Code make git commits for me, is Claude given any instruction about files that look like they hold secrets?**

Yes. Claude Code 2.1.327 improved commits on newer models and in PowerShell: Claude is now told not to commit files that likely contain secrets. The Claude Code changelog gives the scope as "newer models and in PowerShell" and does not list model versions in that entry. The change is an instruction that Claude Code gives to Claude, and it concerns files that likely contain secrets, so it describes what Claude is told rather than a guarantee about every commit.